An endorsement or quote printed without attribution or disclosure is a testimonial issue. Text that looks closely paraphrased from other sources raises a copyright concern, and content that may need compliance review, as in healthcare or financial services, is flagged as regulatory language. Claude is told to look for all three, with or without configured brand guidelines, by the `brand-review` skill in the Marketing plugin of Anthropic's anthropics/knowledge-work-plugins repository.